Usage doubled after a migration to Claude, and weekly prescriber usage was trending steadily upwards, for the AI feature that was adopted fastest in Elation Health's portfolio. This happened against wider growth: following the August 2025 launch of Elation's clinical AI platform, active clinicians' overall adoption of AI tools across it more than tripled. Anthropic's customer story identifies the fastest-adopted feature as Clinical Insights, the Claude-powered chart summary tool in Elation's primary care electronic health record.